Every reporting cycle, Aisha downloads files from her nonprofit's shared drive, hands them to Claude Cowork, and then uploads the results again. She would like Cowork to reach those systems itself, but she wants to stay in charge of what it can touch.

Connectors are the Claude Cowork feature for this. A connector links Cowork to one of the user's systems so that it works with that system directly, which makes Cowork more powerful. The user controls the permissions and access.

To set one up, Aisha goes to Customize → Connectors in Cowork and connects the tools she uses. For finance slide work, the relevant choices are Microsoft 365, Google Drive and, optionally, NetSuite.